**Building a status screen for message batches in Java: where do I start?**

*My team wants a small admin view of our Claude API message batches. I'm using the Anthropic Java SDK and can't spot anything batch-related on the client object itself. Is listing batches even supported?*

It is. Batch processing sits one level down, under the messages namespace, so you reach it with `client.messages().batches()`:

```java
AnthropicClient client = AnthropicOkHttpClient.fromEnv();
client.messages().batches(); // namespace for batch processing
```

That namespace is the SDK's entry point for message batches. Batches can be listed and paginated through, so write your admin view to work through the pages of the list.